**Where a cache breakpoint lands in a computer use conversation**

Picture a turn in which Claude clicks, types and then takes a screenshot, three `tool_use` blocks forming one batch action. If you put a prompt caching breakpoint on the first of them, or on any `tool_result` block in that batch, it takes effect only where the batch ends. To cache up to the computer use toolset's definition instead, set the breakpoint on the toolset declaration itself, never on an individual member. The parameter for this is `cache_control` on the `computer_toolset_20260801` entry in `tools`.